Dominant colors with sharp accents outperform timid, evenly distributed palettes, according to one set of design instructions written for Claude. Those instructions ask for CSS variables so that the theme stays consistent. For type, they steer Claude away from generic fonts such as Arial and Inter and toward a pairing of one distinctive display font with one refined body font. The instructions belong to frontend-design, the skill for frontend interfaces that Anthropic used as an example in "How to create Skills: Key steps, limitations, and examples" (November 19, 2025).